Owen, a sales trainer, hits two messages in one afternoon. A slide deck shows "Claude is unavailable for this document". Later, in a different deck, a spreadsheet he tries to attach comes back with "Restricted by your organization's access policy and not uploaded".

Both come from sensitivity label blocking, an Enterprise plan feature in which an organization chooses Microsoft Purview sensitivity labels that Claude does not work with. It applies because Owen is signed in with an account in that Claude organization, and the messages mean the same in Claude for Excel, PowerPoint, and Word.

"Claude is unavailable for this document" is about the open file: it has a blocked label. Owen can use a different document or ask his admin. "Restricted by your organization's access policy and not uploaded" is about the attachment: it has a blocked label, or its label cannot be read. The fix there is to attach a different file.